**Q: Our semantic search prototype is about to face heavy production traffic. We picked the embeddings vendor on result quality alone. What did we overlook?**

Inference performance is the gap to check. For an embeddings provider, that term covers two things: embedding lookup speed and end-to-end latency. It is a particularly important consideration for large-scale production deployments, which is the stage you are entering.

Because Anthropic does not offer its own embedding model, an app on Claude Platform gets embeddings from an outside provider, and you can weigh speed alongside the other selection factors, namely training data and customization options. If you use Voyage AI by MongoDB, its `voyage-4-lite` text embedding model is optimized for latency and cost.